Enabling Auto-memory is not possible from a Claude Code background session or from a session launched by one of Claude Code's own tools, although disabling it there is still allowed. The restriction dates from the September 29, 2026 release, Claude Code 2.1.285, and it was made to the `/memory` command.